Customers with Tier 4 and custom rate limits were the ones given access at first on the Claude Developer Platform, and Anthropic said wider availability would arrive over the coming weeks. That was the rollout plan Anthropic stated on August 12, 2025 for a feature then in public beta: long context support of up to 1 million tokens for Claude Sonnet 4.